**Requests that won't work with Outlook.com or Hotmail**

Searching a team site or shared drive, reading Teams, checking when other people are free, setting an inbox rule or automatic reply, getting a meeting summary, or opening a shared mailbox or calendar: Claude can do none of these through a consumer Microsoft address. SharePoint is excluded too. What Claude does search is your own OneDrive, along with any shared items you added there. These boundaries apply to the "Personal account" option of Claude's Microsoft 365 connector.